**Must I add `.claude/settings.local.json` to `.gitignore`?**

*A coworker insists we always have to gitignore Claude Code's local settings file ourselves. True?*

Only in one case. If Claude Code writes `.claude/settings.local.json` for the first time in a git repository that isn't already ignoring it, Claude Code appends the pattern `**/.claude/settings.local.json` to your global git excludes file. Because that excludes file is global, the personal settings file is kept out of your commits in every repository, with no `.gitignore` edit on your part.

Your coworker is right about hand-made files. When you created `.claude/settings.local.json` yourself and Claude Code has not yet written to it, add it to `.gitignore` manually.